Speaking to Claude instead of typing on a Mac takes two presses of Caps Lock: one to begin and one to end. In between, the spoken words appear as text in real time, and afterward the user reviews the transcript and clicks the arrow to send it. This is voice dictation in Claude Desktop's quick entry, which works on macOS 14 or later once the voice shortcut, disabled by default, has been turned on.